Whatever a support agent built on Claude tells a customer should be something the business can stand behind. Two failures threaten that: a statement that conflicts with company policy or known facts, and a promise or agreement that the agent had no authorization to make. Verifying responses against policies and facts addresses the first, and Anthropic calls this cross-checking information. Making sure the agent stays away from unauthorized promises and agreements addresses the second, under the name avoiding contractual commitments.